"It only listens on my own machine, so nothing can get in," a freelance web developer reasons about the little server that forwards build alerts to Claude Code. Her browser is open all day on that same laptop.

The server is a Claude Code channel, an MCP server that pushes events into a session (research preview; Team and Enterprise organizations must explicitly enable channels). Binding it to `127.0.0.1` does stop other machines from reaching the port. A web page open in a browser on the same machine can still reach it.

Her TypeScript handler should therefore begin with `Host` and `Origin` checks and refuse non-POST requests before anything goes to Claude:

```ts
async fetch(req) {
  const local = /^(localhost|127\.0\.0\.1)(:\d+)?$/i.test(req.headers.get('host') ?? '')
  if (!local || req.headers.has('origin')) return new Response('forbidden', { status: 403 })
  if (req.method !== 'POST') return new Response('POST only', { status: 405 })
  // forward to Claude
}
```